**Years of agent building taught me to write a detailed playbook for any long task. Where should my prompt effort go with Claude Fable 5.1?**

Put less of it into the playbook. Claude Fable 5.1 can run very long tasks with little guidance on methodology, and this holds especially when the goal is clear, so stating the desired outcome well matters more than prescribing each step. The guidance worth adding concerns when to stop. On complex asynchronous workloads, where no one replies in real time, Claude Fable 5.1 sometimes ends its turn by describing what it would do next or by asking permission for a step the request already covered. A system prompt nudge telling it not to end the turn while work remains addresses that gap.